A QA lead wants Claude to test her company's checkout flow in a browser and also on a desktop. She expects to write a separate named definition for every click and tab action, and she wants a way to take some actions off the table.

The Claude beta Messages API makes the separate definitions unnecessary. The browser toolset (`BetaBrowserToolset20260801`) is a single `tools[]` entry that declares the whole browser tool family, and the computer toolset (`BetaComputerToolset20260801`) does the same for the computer tool family. Neither entry carries a `name`.

To remove actions, she uses `configs` on the entry. The model is served the family's tool with any members disabled via `configs` removed from its schema. If she disables a member there, it is absent from the schema that the model receives.